agri-mcp.tcit.cl is the Claude marketplace connector that lets Claude work inside AGRI, a cloud farm-management platform. Its listed tools for creating operational records in AGRI include these ten:

```
agri_create_application_orders
agri_create_budgets
agri_create_goods_issues
agri_create_goods_receipts
agri_create_harvest_tags
agri_create_invoices
agri_create_machine_tasks
agri_create_purchase_orders
agri_create_tasks
agri_create_watering_control
```

Each name starts with the prefix `agri_create_` and ends with the kind of record it creates. Using them requires an AGRI account.